An operations lead at a consulting firm keeps a hand-edited spreadsheet of expiry dates and fallback amounts for raised spending caps. He would like a script to fill those cells, and he needs to know where such values sit in the API's answer.

Get Spend Limit Increase Request, a beta organization endpoint of the Claude API, shows an `auto_raise` object inside `spend_summary` in its example response:

```json
"auto_raise": {
  "expires_at": "2019-12-27T18:11:19.117Z",
  "reverts_to": {
    "amount": "50000",
    "type": "amount"
  },
  "spend_limit_increase_request_id": "spend_limit_increase_request_id"
}
```

It has three fields. `expires_at` is a timestamp, `reverts_to` is an object with its own `amount` string and `type`, and `spend_limit_increase_request_id` is a string. His script therefore reads `spend_summary.auto_raise.expires_at` for the date and `spend_summary.auto_raise.reverts_to.amount` for the figure.